Assuming x≤y≤z without loss of generality is valid only when the conclusion to be proved is symmetric in x, y and z as well as the problem itself. A solver who checks only the symmetry of the setup has not yet earned the ordering. This rule, with its condition, appears among the olympiad-specific moves in the solver heuristics of the math-olympiad plugin, found in Anthropic's claude-plugins-official GitHub repository.